**Q: Checking my understanding of `ListStatements` in the Amazon Redshift Data API: by default it shows statements from other sessions that assume my IAM role, not only my own?**

Yes, that is the default. The `RoleLevel` field controls it, as the `redshift-api` skill reference in Anthropic's claude-tag-plugins repository explains. `RoleLevel` defaults to `true`, which returns statements run by any session assuming the same IAM role. Setting it to `false` restricts the results to the current IAM session:

```json
{"RoleLevel": false, "Status": "ALL", "MaxResults": 50}
```

Leave the field out, or send `true`, when you want statements from every session on that role.